**Matching 403 and 400 responses to codes when approving a connector**

Code that approves Connector Requests for a Claude Enterprise organization through the Admin API can receive HTTP 403 from the Approve Connector Request endpoint with the error code `sandbox_egress_restricted`. Among the endpoint's HTTP 400 responses, one possible code is `cmek_key_disabled`, alongside others such as `connector_request_denied` and `connector_unavailable`. A client reads the code from `error.details.error_code` in the body of the response. The Connectors API is a beta that excludes Claude Platform (Claude Console) organizations and any organization with HIPAA readiness enabled.